**Which Carvana teams route alerts through Claude Tag, and how far does it take an alert?**

The retail science, verification, and wholesale platform teams at Carvana all receive their initial alerts in Slack, according to Anthropic's case study. Claude Tag monitors the Slack channels where production monitoring warnings appear and begins investigating automatically. The path runs all the way to a fix, with a person reviewing along the way. Alex Devkar, Carvana's SVP of Engineering and Analytics, described it this way: "Our teams are using Claude Tag to move from a production alert in Slack to investigation, a pull request, human review, and ultimately resolution."